A finance team reading a Claude Enterprise cost report by project sees values such as `claude_proj_01KGp4eZNug9ri4kE35RSppq` where it might expect project names. The Usage and Cost Analytics API, whose project grouping is in beta for organizations with access to project tags, returns only IDs. Turning them into names takes a call to the Claude Enterprise Analytics API, and no different Analytics API key is required. For an ID that begins with `chan_` (a project in the new projects experience), call Get Project Usage. For one that begins with `claude_proj_`, call Get Chat Project Usage.